An abstention at the verify stage is not final in Anthropic's math-olympiad skill until one more agent has tried. Before "no confident solution" reaches the output, a single deep-mode agent is started automatically and handed four things: the problem statement, the strongest partial proof from the quick tight-budget solvers, the verifiers' descriptions of the gaps, and the rule of no web access with only bounded local computation. Should that agent also give up, the abstention is recorded. This mandatory rule is Step 6d.